**Q: I've got `get_weather` and `search_files` working as normal tools in Python. How do I convert that call to tool search?**

With the Anthropic Python SDK, add the search entry to `tools` and mark each of your tools `"defer_loading": True`. The call is still `client.messages.create`, here on `claude-opus-5-6`:

```python
client = anthropic.Anthropic()

response = client.messages.create(
    model="claude-opus-5-6",
    max_tokens=2048,
    messages=[{"role": "user", "content": "What is the weather in San Francisco?"}],
    tools=[
        {"type": "tool_search_tool_regex_20251119", "name": "tool_search_tool_regex"},
        {
            "name": "get_weather",
            "description": "Get the weather at a specific location",
            "input_schema": {
                "type": "object",
                "properties": {"location": {"type": "string"}},
                "required": ["location"],
            },
            "defer_loading": True,
        },
        {
            "name": "search_files",
            "description": "Search through files in the workspace",
            "input_schema": {
                "type": "object",
                "properties": {"query": {"type": "string"}},
                "required": ["query"],
            },
            "defer_loading": True,
        },
    ],
)
```

The first entry turns on the regex variant of the tool search tool and stays non-deferred. Claude loads the other two only after finding them through a search.